Users who want MLflow help in Claude Code can phrase a request naturally, such as "evaluate my agent's response quality", and have it sent to the appropriate skill automatically. The routing is done by a dispatcher skill, which the Claude marketplace listing describes as intelligent and as directing MLflow requests to the right specialist. That dispatcher is part of the MLflow Skills plugin, which needs MLflow 3.8+.